Different tiers of a screenwriting tool call different Claude models, all straight through the Claude API. Writers revise scripts for days, so the team wants old notes condensed without losing the reasoning behind the newest drafts, and it needs to know which tiers qualify.

Compaction and preserved thinking covers this: the API writes a summary of earlier messages, and thinking blocks in the turns kept after it can stay valid. On the Claude API it is in beta through the Messages API, with the `compact-2026-09-04` header, for nine models:

- Claude Fable 5.2 and Claude Fable 5.1
- Claude Mythos 5.2 and Claude Mythos 5.1
- Claude Opus 5.6 and Claude Opus 5.5
- Claude Sonnet 5.6 and Claude Sonnet 5.5
- Claude Haiku 5.5

Every compaction request since a thinking block was produced must run on a model with preserved thinking. Sending each one to the conversation's own model meets that condition.